Claude Max, Ultra, and Team plans come with monthly credits for the Claude API, and discounted Team plans are included. A subscriber claims the credits by linking a Claude Console organization to the plan, after which they arrive in that organization. They pay for building and running the subscriber's own applications and agents, and Claude Platform doesn't require a payment method to use them.